Elif's logistics agent on `claude-sonnet-5-6` gained a route-planning tool midway through a long run. After the history was summarized, the tool seemed to be gone, and the loop gave no sign of a problem.

Her Anthropic Python SDK tool runner uses two betas: `compact-2026-09-04`, where `compact_before_next_turn()` replaces earlier messages with a summary, and `inline-tools-2026-09-15`, where tool changes travel as messages. In rare cases a compaction response comes back without `tool_changes` even though the messages it summarized added or removed tools. The model then goes back to the tools in the `tools` param, and the runner doesn't detect it.

To restore the change, Elif calls `add_tools()` (or `remove_tools()` for a removal) again after that compaction:

```py
runner.add_tools(plan_route)
```